If 2,555 days is too short for keeping Safety Cases (Anthropic's investigation requests), Safety Notices or your responses, Enterprise Frontier Safeguards (beta) offers a longer period on Amazon S3 through a value set when you deploy the setup file. Expired, replaced or deleted files of these types linger as noncurrent versions for up to the same number of days. Terraform calls the value `review_expiry_days`. CloudFormation calls it `ReviewExpiryDays`, and setting that is the one exception to the setup file's request not to edit the bucket's configuration once deployed.